The "Troubleshooting" guide for Enterprise Frontier Safeguards (EFS) on platforms addresses three kinds of problem: refused changes, missing controls, and error codes. Here, a platform is a company that serves Claude to its own customers. Such a company turns to this Claude Platform guide when its work with EFS, a beta feature, runs into one of those problems.